**Reviewing a revert PR for Claude Sonnet 4.6, Python SDK. What should the call look like once it's off adaptive thinking?**

The `thinking` argument should go from `{"type": "adaptive"}` back to `"enabled"` with a fixed budget, which is extended thinking:

```python
client = anthropic.Anthropic()

response = client.messages.create(
    model="claude-sonnet-4-6",
    max_tokens=16000,
    thinking={"type": "enabled", "budget_tokens": 10000},
    messages=[{"role": "user", "content": "Which discount should apply first?"}],
)
```

Check that the change takes effect between turns, and expect one prompt cache miss on the next request, since thinking settings belong to the cached prompt. Extended thinking is deprecated on Claude Sonnet 4.6, though the call succeeds. Sending this same `thinking` value to a Claude 4.7 or later model would return a 400 error.